Requests from an aquarium-care chatbot started bouncing after a new feature let hobbyists correct the tank size they typed at the start. The app overwrites that first message and resends the conversation to the Claude API.

The preserved-thinking check explains the failure. It ties each thinking block to the conversation that produced it, so an edit to `system`, `tools` or an earlier message invalidates the block. Wherever the check is enforced, the default outcome is a rejected request.

Sending the correction as a new message avoids the edit altogether. The opt-in alternative has the API drop the failing thinking blocks instead; both its request field and the response's list of dropped blocks need a beta header. Which models are checked, and what a failed check does, change with releases, so read both from Anthropic's Preserved thinking page along with the field and header names.